Copying IDs as quoted strings seemed harmless when an insurance quoting team first wrote its keyless CI access for the Claude API in Terraform. The trouble appeared while retiring the project, when the service account wouldn't go away.

The API can't archive a federation issuer or a service account while an unarchived federation rule still refers to it. The rule has to be destroyed first. Setting two fields by reference, `issuer_id` and `target.service_account.service_account_id`, makes Terraform destroy the rule ahead of the issuer or the service account.

With Anthropic's Terraform provider, the team replaces the literal strings inside `anthropic_federation_rule` with references to the issuer and service account resources in the same configuration:

```hcl
issuer_id = anthropic_federation_issuer.github.id
target = {
  service_account = { service_account_id = anthropic_service_account.ci.id }
}
```